**Q: Does lead-triage score every contact in my HubSpot account? I assumed it just ranks the whole list.**

No. The lead-triage skill in Anthropic's small-business plugin filters HubSpot contacts using two fields. On `lifecyclestage`, it keeps contacts whose stage is Lead or MQL. On `hs_lead_status`, it excludes any contact marked Unqualified. Contacts at other lifecycle stages, and those with an Unqualified status, are left out.

The `hs_lead_status` field has a second job as a tie-break. When scores come out nearly identical and the skill orders leads by its fallback ladder instead, `hs_lead_status` is the first step: `NEW` comes before `IN_PROGRESS`, which comes before an empty status.